Someone pasted a staging value into the production config of a sports-recap writer that local newspapers license. The value is the ID telling Anthropic which newspaper a Claude request belongs to. For days, the calls on Vertex AI kept succeeding and nobody noticed.

That ID belongs to a user profile, Claude Platform's record of an end customer, and starts with `uprof_`. On Vertex AI and Amazon Bedrock, a successful response doesn't confirm that the ID sent matches a profile, so a wrong value can pass unnoticed on those two platforms.

The developer stops treating success as evidence and reads each ID from the newspaper's customer record, where it was stored when `POST /v1/user_profiles` returned it. That endpoint doesn't exist on Vertex AI or Bedrock: profiles come from a Claude API organization or one on Claude Platform on AWS, linked to the Google Cloud project or AWS account before IDs are sent.